**A guided path for registering an EKS workload**

Registering an issuer, adding a service account and defining a federation rule can all be done in one guided sequence that creates the resources for you. For EKS workloads that call the Claude API through Workload Identity Federation, this wizard is in the Claude Console: open the Workload identity page (`platform.claude.com/keys/workload-identity`), click **Connect workload**, then pick the **AWS** tile. Teams that send the configuration to the Admin API instead supply the same issuer and rule values.